**Q: Our single LLM agent is underperforming. Splitting it into several agents is bound to get better results than fiddling with the prompt, isn't it?**

Not reliably. In "Building multi-agent systems: When and how to use them," dated January 23, 2026, Anthropic said that multi-agent systems, meaning several LLM instances with separate contexts coordinated through code, were often applied in situations where a single agent would perform better. Anthropic reported seeing teams invest months building elaborate multi-agent architectures, only to discover that improved prompting on a single agent achieved equivalent results. That judgment came with a qualifier: Anthropic noted that the calculus continues to evolve as models improve, so the statement describes the situation as Anthropic saw it when the article was published.